Counting days correctly depends on the court. Federal courts use calendar-day counting with a weekend/holiday extension under FRCP 6(a), plus a 3-day mail extension where applicable under FRCP 6(d). California courts leave out the first day and count the last (CCP § 12), move a weekend or holiday deadline to the next court day (§ 12a), and extend time for mail, fax or electronic service (§ 1010.6 / § 1013). That summary, which governs every deadline row, comes from `plausibility-bands/CA.md` in Anthropic's legal-clinic plugin.